# Briefing: Where report-pack Pauses for the Owner and Where It Does Not

**Subject.** The report-pack skill belongs to Anthropic's Small Business plugin and lives at small-business/skills/report-pack/SKILL.md in the anthropics/knowledge-work-plugins repository on GitHub. It delivers an owner's custom recurring report pack on a set cadence. The pack is defined once and afterwards arrives on schedule without the owner being asked again, and the skill's approval gates are placed to match.

**The gate that exists.** A gate is a point where Claude waits for the owner's approval. In Step 1, the `report-builder` skill builds the pack, and a brand-new pack gets one confirmation of its spec before it runs. A pack that already has a saved definition passes straight through.

**The gate that is left out.** No approval stands between `report-builder` and the second skill in the chain, `business-pulse`. The reason given is that both steps only read data. Because nothing is sent, posted or written to a ledger, there is nothing for the owner to approve.

**What the ungated step produces.** In Step 2, Claude gives `business-pulse` the period that the pack covered and receives five things back:

- cash
- sales trend
- pipeline
- a watch list
- the one thing needing attention

The skill treats this pulse as context for the pack rather than as a second report. It exists to answer a question that the pack always raises: "the numbers moved, but is the business fine?"